**One of my projects showed up paused after moving to the latest Claude Security. How do I get it scanning again, and will that cost anything?**

The project's owner can click "Resume scans". Resuming turns on continuous monitoring in the latest version of Claude Security, the version that scans repositories as code changes. It does have a cost: continuous monitoring is charged at token cost. Projects that had a schedule turned on in the earlier version normally start continuous monitoring by themselves, without anyone clicking the button, and that is charged at token cost too. These details come from the Claude changelog entry of November 23, 2026, on the retirement of the earlier version.